The artifact style guide of the Claude for Manufacturing plugin, `shared/artifact-style.md`, describes the pages that the plugin's skills build as operating tools for a plant. Its examples are a data quality report, a morning production report, a bad-actor ranking and a cost-basis sheet. The guide holds that "Legible and defensible beats flashy," and it rules out both hero banners and marketing gradients.